Lena, a TypeScript developer, has read how a Model Context Protocol (MCP) client can use a web address as its identity, but she learns best from working code. She has started guessing at the flow in a scratch project.

A prototype already exists. SEP-991, the MCP proposal created 2025-07-07 for OAuth Client ID Metadata Documents, points to pull request #839 in the `modelcontextprotocol/typescript-sdk` repository, at https://github.com/modelcontextprotocol/typescript-sdk/pull/839. It demonstrates four things:

1. hosting the metadata document on the client side
2. fetching and validating the metadata on the server side
3. integration with existing MCP OAuth flows
4. error handling and fallback behavior

Lena can follow both halves of the exchange there. The code is a prototype, and SEP-991 is preserved as a historical record, so she checks the current MCP specification for authoritative requirements before shipping.